**`Hub.post` in the Claude Cookbook latency multi-agent recipe**

`Hub.post(sender, recipients, content)` delivers a message between agents in the Python Claude Cookbook recipe "Multi-agent teams under latency pressure and budgets", where `Hub` is a run's shared state. Only recipients whose status is `"active"` or `"waiting"` get it, since a finished agent reads nothing. The return value lists the recipients that actually received the message.

```python
def post(self, sender: str, recipients: list[str], content: str) -> list[str]:
    delivered = []
    for rid in recipients:
        if self.status.get(rid) in ("active", "waiting"):
            self.inbox[rid].append({"from": sender, "content": content})
            self.event[rid].set()
            delivered.append(rid)
    return delivered
```